Tomás maintains a desktop research assistant that acts as a Model Context Protocol (MCP) client. A server he connects to can report how far a long literature search has come, yet his app never hears anything until the final answer arrives. He assumed the updates would show up by themselves.

Under the MCP specification, version 2026-07-28, a client that wants progress updates for a request asks for them by including a `progressToken` in that request's metadata, the `_meta` object inside `params`. The token is an identifier that the server repeats in each update. The `params` of his request need this entry, alongside the required `_meta` fields that every request MUST carry:

```json
"params": {
  "_meta": {
    "progressToken": "abc123"
  }
}
```

The token is added per request. Once it is there, the server MAY send `notifications/progress` messages, though it can still choose not to.